"Claude Opus 4.7 or earlier" is the first of four cumulative groups of extra steps for reaching Claude Fable 5.2; the others start at 4.6, 4.5, and 4.1. Every group that includes your current model applies. This first group has two items: remove any context-window beta header, and, if the code rebuilds the conversation history to update instructions, send a mid-conversation system message instead.